# Planning checklist: prompt caching for an Agent SDK fleet

A team that runs many automated Agent SDK processes benefits when those processes reuse cached prefixes, the unchanged opening portion of each request. These points deserve a check before rollout.

**Know the bucket.** Claude Code assigns a cache TTL (time to live, five minutes or one hour) per request. Agent SDK turns count as main conversation, together with the helpers run inline with them. Subagents, workflows, forks, compaction, and similar outside requests form a second bucket with separate controls.

**Remove the auto memory location from the system prompt.** Claude Code's system prompt embeds auto memory paths. Moving that location out improves caching across users and machines for Agent SDK fleets.

**Keep requests aligned.** The API lets two requests share a cache only when model, speed, and prefix all match. Sharing also stops at the organization boundary and, on some providers, at the workspace boundary within an organization.

**Check the route to the model if the hour matters.**

- An LLM gateway set with `ANTHROPIC_BASE_URL` has to pass the `anthropic-beta` header along unchanged, because part of the one-hour request travels there.
- With the Claude apps gateway, ask the administrator to request the one-hour TTL in a gateway policy.
- On Amazon Bedrock, caching support, the minimum cacheable prefix length, and access to the one-hour TTL each depend on the model. Cache token counts stuck at zero are the signal to review supported models, regions, and limits in the Amazon Bedrock documentation.